`assertion.url` and `exchange.token_url` are the two addresses that a self-hosted Claude Managed Agents server calls, in that order, to get a short-lived model gateway token under `supplier: oauth_exchange`. The first is an HTTP callback that you build, and `auth` says how the server authenticates to it. The callback returns an assertion, a signed statement that is usually a JSON Web Token. The second is your OAuth token endpoint, which receives the assertion and `grant_type` and returns the access token for the gateway.

```yaml
inference:
  credentials:
    supplier: oauth_exchange
    assertion:
      url: "https://app.example.com/assertion"
      auth: { type: mtls, cert_file: /etc/callback/client.pem, key_file: /etc/callback/client.key }
    exchange:
      token_url: "https://login.example.com/oauth2/token"
      grant_type: "urn:ietf:params:oauth:grant-type:jwt-bearer"
```